`/claude-api cost-optimize` runs the holistic cost workflow for a project that calls the Claude API. Its coverage spans request shape, caching, loop structure, output, batching, effort and model. The steps are executed in order. Step 0 establishes the scope, the quality bar and the baseline, and Step 4 closes the workflow with two deliverables: the cost profile and the changes.

```
/claude-api cost-optimize
```